Family-history researchers paste census records and letters into a genealogy assistant for hours. Its developer planned to let each conversation grow until it no longer fit, and only then ask Claude to boil it down.

That order fails. On-demand compaction, the Claude API beta enabled with the `compact-2026-09-04` header, lets an application pick the moment of summarization by sending the conversation with `"compaction": {"type": "summarize"}`. The conversation in that request still has to fit the model's context window, so a history that has already outgrown the window is too late to compact.

The assistant should choose a limit below the context window and compact on passing it. Adding `input_tokens` and `output_tokens` from the last response's `usage` estimates the next request's size. With prompt caching, `cache_read_input_tokens` and `cache_creation_input_tokens` have to be added as well.